**I built an agent with launch-your-agent a while back and have lost track of what I set up. Is there a way to get a recap now, or was that only available at the end of the build?**

You can get one now. The anthropics/launch-your-agent repository includes a companion Claude Code skill, stored in `.claude/skills/wrap-up/`, that serves as an explicit close-out or status check for a built agent. It works when you finish the build or at any time later. Type:

```
/wrap-up
```

It does three things: refreshes your agent's overview page, recaps every primitive (Claude Managed Agents building block) you now own, and suggests the next 1–2 upgrades.